Credentials created by `ant auth login`, the sign-in command of the `ant` CLI, authenticate Claude API requests made from `curl` or another HTTP client. The developer sends the login's access token as a bearer token in the `Authorization` header. Continuous integration (CI) is the exception: jobs that run there should use Workload Identity Federation to authenticate to the Claude API.